**Steps to clear "needs an entry for the wait tool"? I have both plain conversations and threaded ones.**

The Messages API returns `a request with a running or late result needs an entry for the wait tool` when `messages` contain such a result and `tools` lacks that entry.

1. Check `tools` for a custom tool named `wait`. It isn't accepted as the wait tool, so rename it and its earlier calls in `messages` first.
2. Declare the wait tool in `tools`.

That covers plain conversations. Message threads need more work, because a continue request can't send `tools`. Replay the conversation in a new create request that declares the wait tool.